The `setPlatformSettings` mutation in the TRES MCP GraphQL API requires its DateTime values, such as `minLastSyncedAt`, to be written in ISO 8601 with a timezone. The documented form is `"2025-01-01T00:00:00+00:00"`, where the trailing `+00:00` supplies the timezone. A call that sets such a value looks like this:

```graphql
mutation {
  setPlatformSettings(
    platform: ARBITRUM
    minLastSyncedAt: "2025-01-01T00:00:00+00:00"
  ) {
    settingsId
    platformSettings {
      minLastSyncedAt
    }
  }
}
```